**Questions and answers about one `claude mcp add` command**

This command adds a Python MCP (Model Context Protocol) server to Claude Code at user scope, which makes it available in all your projects:

```bash
claude mcp add --scope user rooms -- \
  uvx --with requests --from "mcp[cli]==2.4.0" mcp run /path/to/server.py
```

**What does the `--` on its own do?** It separates two halves. The left half configures Claude Code with a scope and a server name, and the name `rooms` labels the server's tools. The right half is the command that starts the server.

**Where does `uvx` come from?** It comes with uv, a Python package manager made by Astral.

**Why start the server through `uvx`?** A user-scope start command runs in every project you open. `uvx` puts the MCP Python SDK in a temporary environment, so the server depends on nothing in the project and alters nothing there. In `mcp[cli]==2.4.0`, `[cli]` brings in the SDK's command-line tools and `==2.4.0` fixes the version that was tested.

**Why a full path?** It lets `mcp run` locate the server file from any folder. `/path/to/server.py` stands for the path on your computer.

**Why `--with requests`?** This server needs the `requests` package. The temporary environment wouldn't contain it otherwise, even after a pip install.

**How does the right half help with debugging?** `claude mcp list` reports a failure without its cause. For a wrong path it shows `✘ Failed to connect — CONNECTION_CLOSED: Connection closed`. Run everything after the `--` in your terminal and the actual error appears, for example `File not found: /path/to/server.py`.